**Q: New to this: how do I delete the stored credentials of a Claude Enterprise MCP tunnel running on Docker Compose? Can I type `rm -r data`?**

The `data/` directory is the right target, but spell out its full path. Other directories can also be called `data`, and the full path protects them from being deleted by mistake.

```bash
sudo rm -r /path/to/mcp-tunnel/data
```

Replace `/path/to/mcp-tunnel` with the deployment directory of the install you're cleaning up. This is the last removal step, done after the tunnel is archived, and each Docker Compose install needs it. Removing the credentials ensures a new install doesn't use the tunnel's certificate authority again.